Ingrid, a marine biologist, doubts that a few words about her aim could change what Claude gives her. An exercise in Claude Academy's AI Fluency for Scientists (beta) lets her test it. She opens claude.ai in three browser tabs and pastes one prompt into each separate chat. The first reads:

```
I'm a [your role] and my work focuses on [your research area]. My goal is to learn more about how AI works. Your goal is to make me a step-by-step plan.
```

The second and third are identical except for the middle sentence: "My goal is to accelerate my work using AI." and "My goal is to improve the quality of my work using AI." Ingrid then compares the three answers to see how framing the goal shifted Claude's approach.